Output controls are rejected on an on-demand compaction request (Claude API beta, header `compact-2026-09-04`), because they would do nothing on a call that only writes a summary. The rejected controls are `stop_sequences`, `output_config.format` (written `output_config.format_` in Ruby), and `tool_choice` when its type is `any` or `tool`. A fourth parameter, `context_management`, also has to be left out, for a different reason: it cannot be combined with on-demand compaction on one request.